**Avoiding an unwanted dynamic workflow in Claude Code**

Writing "workflow" in a Claude Code prompt could once launch a dynamic workflow (many agents orchestrated in the background). From version 2.1.160 on June 2, 2026, that word no longer triggered a run, because the keyword became `ultracode`; asking for a workflow in one's own words still worked. Earlier, version 2.1.157 of May 29, 2026, had supplied two escapes. Pressing backspace directly after the keyword dismissed the request, matching alt+w, and `/config` gained an option to stop the trigger, named "Workflow keyword trigger".